Before trusting a generated greenhouse heating schedule, a farm software developer wants a short account of the reasoning printed above the final answer. He tests in a terminal first, then ports to Python.

Summarized adaptive thinking does this. `type: adaptive` lets Claude decide how much to think, and `display: summarized` returns a summary in each `thinking` block. Claude Opus 5.6 (`claude-opus-5-6`) leaves that field empty by default. The `ant` CLI takes YAML:

```bash
ant messages create <<'YAML'
model: claude-opus-5-6
max_tokens: 16000
thinking:
  type: adaptive
  display: summarized
messages:
  - role: user
    content: Plan a March heating schedule for tomatoes.
YAML
```

The Anthropic Python SDK version loops over `response.content`, reading `block.thinking` or `block.text` according to `block.type`:

```python
import anthropic

client = anthropic.Anthropic()

response = client.messages.create(
    model="claude-opus-5-6",
    max_tokens=16000,
    thinking={"type": "adaptive", "display": "summarized"},
    messages=[{"role": "user", "content": "Plan a March heating schedule for tomatoes."}],
)

for block in response.content:
    match block.type:
        case "thinking":
            print(f"\nThinking summary: {block.thinking}")
        case "text":
            print(f"\nResponse: {block.text}")
```